A restart error at `requires_action` delays the reading of your input in Claude Managed Agents (beta) sessions with async tools. The error is an `exhausted` one from outside a model request, a `session.error` event whose `retry_status` has the type `exhausted`, and it comes as the server starts to run the thread again. When a call still waits on you at that point, the message or answer that you sent stays unread until the thread gets its next input. The thread goes idle with `requires_action` once more, and its scripts stay open.